**Can I get a machine-readable list of my running Claude Code sessions? I want to wire one into my tmux status bar.**

Yes. Claude Code 2.1.145 added a JSON output mode to the `claude agents` command:

```bash
claude agents --json
```

It lists your live Claude sessions as JSON, and the changelog names scripting uses like yours as the purpose: tmux-resurrect, status bars and session pickers. If what you mainly want is to notice when an agent needs you, the same release also changed the terminal tab title of `claude agents` to show how many agents are awaiting input, so a window you have alt-tabbed away from tells you when one needs attention.